**`maxInputTokens` means context window in the PHP Models API**

`maxInputTokens` is the model's context window as the Claude API PHP SDK reports it. The value is found on the model that `$client->models->retrieve($id)` returns. That method fetches exactly one model, identified by the ID passed to it, so no list or paging is involved when the ID is already known.

```php
$model = $client->models->retrieve('claude-opus-5-6');
echo $model->maxInputTokens, "\n";
```